**Handover memo: where our Claude API cost work stands**

You are inheriting the document-review service at the point where the easy savings have run out. Prompt caching is on, the prompts have been trimmed, and the overnight jobs go through batch processing. None of that lowered output quality.

What remains is different in kind. Effort, budgets, model choice and multi-model designs all buy a lower bill by giving up some capability. For that reason each one has to be proven on our eval, the scored set of sample tasks, and you should change a single thing per experiment and then keep it or revert it.

Finance has asked whether a cheaper Claude model would do. Please hold that question until effort has been swept. Effort, set through `output_config.effort`, adjusts the depth of thinking and of tool calls while leaving the model as it is, and it comes ahead of a model switch in the order of tradeoffs. One check comes first: the parameter is not available on every Claude model, so verify that ours exposes it. If it does, run the eval at each level that the model accepts with our `thinking` setting, and compare pass rate with cost per completed task.

Look at the sample before you run anything. Most of our saved cases are short, routine contracts, and easy tasks are where effort levels look most alike. A sweep over those alone could suggest that higher effort buys nothing. Add the long agreement with conflicting amendments that the reviewers keep complaining about. Known hard cases of that kind represent the hard tail of the workload, which is where higher effort earns what it costs.